**I left `review_expiry_days` at its default of about 7 years, so review summaries should last that long too, right?**

They won't. In the Terraform file for an Enterprise Frontier Safeguards (EFS) customer-held S3 bucket on Claude Platform, two lifecycle rules match a summary, and the shorter limit applies.

One rule covers every object whose name starts with `review-`. It expires those objects after `review_expiry_days` (default 2555), and their noncurrent versions after the same number of days. A second rule covers `review-summaries/` and uses `transcripts_expiry_days` (default 28), with noncurrent versions expiring after 3 days. With both defaults, a summary expires after 28 days.

Objects under `transcripts/` follow the same timing as that second rule: `transcripts_expiry_days`, then 3 days for noncurrent versions.